**The Snagajob plugin for Claude: an overview**

Snagajob appears in the Claude marketplace as a plugin listing at claude.com/marketplace/plugins/snagajob, under the tagline "Find your next job." Its purpose is to let a person look for hourly jobs on Snagajob while staying in the chat with Claude. The listing carries an "Add to Claude" button, which opens in a new tab and is the way the plugin is added.

Once Snagajob is part of the conversation, a job seeker can search for hourly and part-time work nearby. A search can start from a job title, a location or an industry. The person can also filter by location, industry and job type, and browse listings from employers that are actively hiring in the area.

Two tools come with the plugin. One is named `search_jobs` and the other is named `get_job_details`.

The marketplace listing describes its intended audience in one sentence: "Whether you're looking for a first job, a side gig, or a full-time hourly role, Snagajob connects you to opportunities fast." That sentence is the listing's own claim, and it names three kinds of job seeker: someone entering work for the first time, someone who wants a side gig, and someone after an hourly position with full-time hours.